**Q: Need copy-paste wording. Claude Opus 5.6 over-reads when answering questions from our internal wiki.**

Put this at the start of your system prompt:

```text
Keep each tool output small. Use narrow search terms and print only the few lines or the one section you need. Widen only if the first look misses. The reader sees only your final answer, not your research, so anything you found and left out is lost to them.
```

It targets Claude Opus 5.6 applications with search or document tools, such as wiki lookup, where the model reads more than the task needs. The text isn't recommended for coding. In Anthropic's testing it also slightly lowered scores on web research and workflow evaluations, so check answer quality on your own questions after adding it.